Limiting which files and network destinations a process can reach does not have to involve a container. An agent, a local MCP (Model Context Protocol) server, a bash command or any other process can be confined by the operating system's own sandboxing primitives, with proxies filtering its network traffic. The lightweight tool built on this approach is Anthropic Sandbox Runtime (`srt`), whose code lives on GitHub at anthropics/sandbox-runtime.